# Note to a new administrator: taking Claude out of a Slack channel

You'll soon be asked to "clean up" a channel with the Claude Tag API (beta, Claude Enterprise organizations only). Here is what I wish I'd known first.

Ask whether the team still wants the channel's sessions and memory. If it does, reset the channel. Clear its settings one by one and leave out the reply mode, because that one can't be cleared. Should the request come back with `runner_pool_restricted`, drop the environment setting and send it again. The channel's own Claude Tag Bundle attachments go away only if you also detach each Bundle. Afterward, whether Claude is on is inherited.

If the team wants the channel out of Claude Tag, the usual precondition is that Claude is off there. Switch it off on the channel, not on the workspace. A channel where Claude is on, through its own setting or through inheritance, answers a removal with `400` and `slack_channel_enabled`, and stays in place.

One kind of organization works differently. Under a restricted compliance configuration, such as zero data retention, the API can't turn Claude off, so a removal request from that organization removes the channel even with Claude on.

You don't need to strip out plugins, skills or channel managers beforehand, since none of them blocks a removal. And a `503` is no cause for investigation at first sight: the API was unable to read the settings it uses to check whether Claude is on, it removed nothing, and you should repeat the request.